**After an update to our Managed Agents agent, a custom tool's permission policy reverted to `always_allow`. We just read the tools, changed something small and sent them back. Why?**

The likely cause is that the outgoing request lacked `permission_policy` on that tool. In Claude Managed Agents (beta), updating an agent or a session requires each custom tool to carry its own `permission_policy`; a custom tool sent without it returns to `always_allow`. On an agent update, the `tools` array you send fully replaces the stored one.

Round-tripping tools is a case to watch. When you resend tools that you read earlier, inspect the request and verify the field is still present on every custom tool. The Java and PHP SDKs name it `permissionPolicy`, while C# and Go use `PermissionPolicy`.